**Q: We often talk to Claude directly in the Slack channel rather than inside threads. After an admin changes the Claude Tag configuration, when do those replies start reflecting it?**

They reflect it starting with the next channel message. At a channel's top level, outside any thread, Claude Tag works from a single long-lived channel session. After a configuration change, such as a bundle being added to or removed from the channel, Claude replaces that session when the next message arrives in the channel. Top-level replies pick up the change from then on.

Threads behave differently. One that is already running keeps the skills, plugins, and custom instructions it started with, so a change to where a bundle applies takes full effect only in new threads.